"Which model will be driving the desktop if I change nothing, and who decides how long it reasons?" A university lecturer asks this while preparing a classroom demonstration of an AI agent that controls a computer. He is using the Anthropic Computer Use Demo from the anthropics/claude-quickstarts repository, an environment and set of tools that let Claude control a desktop.

The demo defaults to Claude Opus 4.8, identifier `claude-opus-4-8`, which the demo's README calls the latest model. It runs with adaptive thinking: Claude Opus 4.8 decides for itself how much to reason, steered by a selectable effort level. If the lecturer leaves the model unchanged, his students see Claude Opus 4.8, and the effort level is the setting he can select to steer its reasoning.